For payment processing and financial infrastructure tools in Claude, the Claude marketplace has a connector that can be added through an "Add to Claude" link on its listing. That connector is Stripe. Its tools, among them `get_balance_summary` and `stripe_analytics`, are defined by Stripe's Model Context Protocol (MCP) server for use by AI agents.